**Q: When I give the clinical-trial-protocol skill a drug, what does it look up first?**

It starts by classifying the product. The skill, part of Anthropic's anthropics/healthcare GitHub repository, has a drug and biologics regulatory workflow at Step 2.2 of its research step, which runs only when the intervention type is "drug" or "biologics". Claude is told to query Drugs@FDA and the Orange Book for the drug's name and settle three points. The first is novelty: a new chemical entity (NCE) or a previously approved moiety. The second is regulatory status: over-the-counter or prescription (21 CFR 330-358), and whether the drug is a controlled substance in Schedule I-V (21 CFR 1308). The third is product type: small molecule, biologic or biosimilar.